Matter workspaces in the regulatory-legal plugin of Anthropic's claude-for-legal repository keep one client's or engagement's context separate from others, and they are off by default. In-house users run at practice level only and never see them. The feature turns on in one of two ways. It is enabled at cold-start, the plugin's first-run interview, for users in private practice. It can also be enabled by editing `## Matter workspaces` in the practice-level CLAUDE.md, the file that holds the practice profile.